**Q: Our storefront is PHP and our admin tool is Ruby. Is the Anthropic SDK alone enough for Claude Models on Google Cloud (Anthropic managed), or is there something Google-specific to pull in?**

In both languages, the install adds a Google auth package alongside the Anthropic SDK.

PHP installs `google/auth` next to `anthropic-ai/sdk`, and the client is `Anthropic\GoogleCloud\Client`:

```bash
composer require anthropic-ai/sdk google/auth
```

Ruby installs `googleauth` next to `anthropic`, and the client is `Anthropic::GoogleCloudClient`:

```bash
gem install anthropic googleauth
```

These PHP and Ruby clients for Claude Models on Google Cloud (Anthropic managed) are in beta. Each resolves your Google credentials and builds the base URL from your project, location, and workspace ID.